When a landscaping firm's designer goes on leave, a colleague takes over her garden-layout chat with Claude Sonnet 5.6. The app copies the history into a new record with a new ID and a different staff login. The developer wonders whether Claude's earlier reasoning is tied to the old session and has to be stripped out first.

It can stay. Claude Sonnet 5.6 has preserved thinking, so the Claude API runs a prefix check on the thinking blocks sent back, comparing `system`, `tools`, and the earlier messages with what each block's signature recorded. That check considers content alone and ignores sessions, IDs, and users. A fork or a brand-new request passes if it carries the same content.

The copy must therefore be faithful. Putting the colleague's name into the system prompt would change `system` and fail the check, so state the handover in a new message at the end.